**Q: What permissions should `~/.claude` have on the SSH host, and how much does Claude Desktop enforce?**

Keep `~/.claude` writable by the SSH user alone. For `/resume` on a Linux or macOS SSH host (Claude Desktop 6.28899.6 or later, on Amazon Bedrock), Claude Desktop checks a Claude Code session file's owner and mode and nothing finer. It makes that check only where the host can tell who owns a file. On such a host, it refuses a file that another user owns, or that the file's group or everyone can write. The refusal applies at two points: when the user selects the session, and again at the first message.